Some formulas are beyond LibreOffice: those using functions it lacks (`_xlfn.XLOOKUP` and `_xlfn.LET` are examples) and those linking to another workbook. During recalculation such cells simply retain their previous contents, and once openpyxl has saved the file that means no value until Excel opens it. Claude is told to leave the formulas in place and pull their numbers from the original file with `data_only=True` if they are needed earlier. In Anthropic's xlsx skill, from the anthropics/skills repository, `recalc.py` lists these cells under `not_computed`, even on a `success` status.